**`_state.json` in eval hill-climbing**

`_state.json` holds the loop state and report configuration for the `/claude-api hillclimb` workflow, which improves a Claude-powered app by rerunning a fixed eval after each change. Its keys include `current_round`, `reps`, `goal`, `approve_each_round`, `best`, `train_ids`, `test_ids`, `harness_paths`, `harness_sha`, `metrics`, `perf_fields` and `prices`. Only the split ids, `train_ids` and `test_ids`, are required. This excerpt shows a loop in round 2 that is raising `pass` while holding cost:

```json
{ "current_round": 2, "reps": 2,
  "goal": {"target": "pass", "direction": "higher", "hold": ["cost_usd"]},
  "approve_each_round": false,
  "best": {"round": 1, "test_score": 0.70} }
```